**Q: Can someone show a minimal Python call that gives Claude every tool on a remote MCP server?**

This call uses the Anthropic Python SDK and the beta MCP connector, which reaches remote Model Context Protocol (MCP) servers from the Messages API:

```python
client = anthropic.Anthropic()

response = client.beta.messages.create(
    model="claude-opus-5-6",
    max_tokens=1000,
    messages=[{"role": "user", "content": "What tools do you have available?"}],
    mcp_servers=[
        {
            "type": "url",
            "url": "https://example-server.modelcontextprotocol.io/sse",
            "name": "example-mcp",
            "authorization_token": "YOUR_TOKEN",
        }
    ],
    tools=[{"type": "mcp_toolset", "mcp_server_name": "example-mcp"}],
    betas=["mcp-client-2025-11-20"],
)

print(response)
```

The toolset has only `type` and `mcp_server_name`, so all of the server's tools are enabled with default configuration. The method is `client.beta.messages.create`, with the beta header passed in `betas`. This example sends `mcp-client-2025-11-20`; the header listed in the feature's metadata is `mcp-client-2026-11-21`.